**Three things an MCP server may need mid-operation**

Partway through handling an operation, a Model Context Protocol (MCP) server may need help from an LLM, more input from the user, or knowledge of shared storage locations. Sampling (`sampling/createMessage`), elicitation (`elicitation/create`) and list roots (`roots/list`) meet those needs in that order. All three were meant to work reactively inside another MCP operation, such as a tool call, resource request or prompt, an intent spelled out in SEP-2260 (2026-02-16).